**Moving the self-hosted Agent Proxy to an older Claude Code**

The self-hosted Agent Proxy should not be moved to an older Claude Code version, with one exception: rolling back an update. Each Claude Code version pins one proxy version, so the choice of Claude Code also sets which proxy runs after the next restart. Routine maintenance goes forward, to a newer Claude Code. To prepare for a possible rollback, record the proxy account's `claude --version` output before updating a proxy on a VM.